**Per-request ID validation beyond the Claude API**

Claude Platform on AWS, Claude Models on Google Cloud (Anthropic managed), and Microsoft Foundry deployments hosted on Anthropic treat user profile IDs the way the Claude API does. A user profile ID is the `uprof_` value that attributes a request to an end customer, and all four check it on every request. When the check fails, for instance because the ID is malformed, the response is a `400` error of type `invalid_request_error`. Amazon Bedrock and Claude Models on Google Cloud (Google managed) are not part of this list.